The Claude API memory tool leaves security safeguards to the developer. The tool is client-side: Claude only requests file operations, and your application is what runs each one against storage you control. Safeguards to build into your handler and storage include validating every path against directory traversal, capping file size, stripping sensitive data before writes, and periodically deleting memory files that haven't been accessed in a long time.